Spotting the ways AI goes wrong in a conversation is a skill that Claude Academy teaches in its AI Fluency collection, one failure mode at a time. To learn when sycophancy tends to appear and how to steer AI towards truth, a learner picks "What is sycophancy in AI models?" For the meaning of bias, its possible causes, and ways to notice it, the explainer is "Why does bias exist in AI models?" The meaning of hallucination, its possible causes, and tactics for catching it are in "Why do AI models hallucinate?"